**Our team writes everything in PyCharm and IntelliJ. I assumed Claude Code's editor support was VS Code only. True?**

That's a mistaken assumption. Claude Code also has a JetBrains extension, which covers IntelliJ, PyCharm, WebStorm, and other JetBrains IDEs. It runs the Claude Code command-line interface in your IDE's terminal and adds a diff viewer and selection sharing. Third-party providers work with it as well. Teammates who prefer other surfaces can share the project with you, since local sessions in the CLI, Desktop, and the IDE extensions all read the same settings, `CLAUDE.md`, and `.mcp.json` files.